**Q: I want to send actual code to Claude Cookbooks, not just report bugs. Where are the setup steps and the rules my pull request has to follow?**

They are in the repository's CONTRIBUTING.md file. The issue guidelines of anthropics/claude-cookbooks (`.github/ISSUE_GUIDELINES.md`) point anyone ready to contribute code to CONTRIBUTING.md for four topics:

- development setup instructions
- code quality standards
- PR (pull request) guidelines
- testing requirements

The issue guidelines mention CONTRIBUTING.md in two other places as well. Reviewing it is one of the steps asked for before opening an issue, and it is named as the place where the PR review process is described.